The save went through without an error, yet a florist's order-taking bot shows nothing readable in its second bucket. The developer had pointed **Sealed Safety Data storage** at one bucket and **Safety Case and Transcript storage** at another.

Those two settings match the two bucket roles in Enterprise Frontier Safeguards (EFS, in beta). The Safety data bucket, in the company's own cloud account, holds Sealed Safety Data, which is prompts, responses, and model reasoning encrypted in Anthropic's format. This is customer-owned storage. The Case bucket is where Anthropic sends Transcripts and Safety Cases in a form the team can read.

One bucket can fill both roles, and that's the arrangement to plan for. A different bucket might not receive Transcripts and Safety Cases, even if the save succeeds. The fix is to select the same bucket under both settings on the Data retention page in the Claude Console.